**I'm new to this. I want Claude to set reminders for me, so wouldn't one "set reminder" tool be enough? What else would it need?**

The reminder system in the Claude Academy course on Claude with Google Cloud's Vertex AI, written in Python, gives Claude three tools, each for its own reason:

- `get_current_datetime`, because Claude needs to know the current date and time.
- `add_duration_to_datetime`, because the course does not treat Claude as perfect at date-time addition and has a function do that arithmetic.
- `set_reminder`, because the system needs a way to set a reminder.

The second tool matters for a request like the course's test, a reminder 177 days after January 1st, 2050, where the date has to be calculated before the reminder can be set. In the course, `set_reminder` is a placeholder that only prints a confirmation.